Ingrid, a freelance developer, asked Claude to forward a stack trace from her web work to the conversation for her client's mobile app. Claude displayed the text with three buttons, and she wants to know which to press.

She's seeing the first-message check for messages between Projects in Claude Code (public beta), where a project is one ongoing conversation coordinating related tasks. The first time you message a project, Claude shows the message and asks before sending:

* **Allow once** sends this message.
* **Always allow** sends it and lets the two projects message each other from then on.
* **Deny** leaves it unsent.

For a single handover Ingrid picks **Allow once**; for regular back-and-forth, **Always allow** fits. Messaging is available on Pro, Max, and Ultra plans, and on Team and Enterprise plans after an Owner turns on **Messages between projects**.